Planning a project before anything is created has its own place in Lovable, the platform for making full-stack apps and websites through conversation. That place is called chat mode. The reasoning in chat mode is brought by Claude, according to the listing for Lovable in the Claude Marketplace, so a user who is working out a project plan there is drawing on Claude.